**Pairing session: a new teammate learns Claude Managed Agents**

Ines had the release-notes summarizer open when Daniel sat down. It was an agent built on Claude Managed Agents, using the built-in tools known as the agent toolset.

"Why does `managed-agents-2026-04-01` show up in our request setup?" Daniel asked.

"That's a beta header," Ines said. "Claude Platform uses those to give developers experimental features and new model capabilities early, ahead of the standard API. The toolset is in beta and requires this one."

"Are we tied to the Claude API, then?"

"No. The Managed Agents API also runs on Claude Platform on AWS and on Amazon Bedrock. It's beta for all models in all three places."

Daniel scrolled through the agent's recent work. "It pulls each changelog by URL. Would that behave the same everywhere?"

"It uses `web_fetch` for that, the tool that retrieves content from a URL. On the Claude API and Claude Platform on AWS it's there. On Amazon Bedrock it isn't, and neither is `web_search`. Bedrock is the only one of the three with that gap. For searching, a Bedrock agent can use AWS's Web Search Tool through Amazon Bedrock AgentCore Gateway, but our agent depends on fetching, so we'd have to rethink that step before moving there."

"One more thing. I can see a run from weeks ago. I assumed it would be gone."

"A session is a stateful resource," Ines said. "Its transcript stays stored until we delete it. If you want our test runs cleared out, one of us has to do the deleting."